**Q: Small Business plugin: what format do I get with no preference saved?**

An HTML artifact in the plugin's house style, and nothing else. In Anthropic's Small Business plugin, the skills governed by `small-business/shared/document-format.md` render the document that way when no document preference is stored. The same happens when the owner picked "whichever fits the moment", because the plugin treats that choice the same as no preference at all.

There is one condition. If a specific downstream mechanism requires a real file, such as DocuSign e-signature routing or an upload field that only accepts a file, that file is produced regardless of preference.